**Q: Does Anthropic do anything about malicious instructions that show up in screenshots, or is that all on me?**

Anthropic adds a layer of defense. When you use the computer use tool on Claude Platform, classifiers automatically scan what the tool returns, screenshots included, looking for potential prompt injections, meaning instructions in content that could override yours. If the classifiers flag one, they steer the model to check whether the instruction really came from you before it acts on it. This works on top of training that teaches the model to resist injections. Part of the job remains yours: precautions such as a minimal-privilege virtual machine or container and a domain allowlist stay important with the classifiers running.